If one RPC does everything, even the simplest Model Context Protocol (MCP) client has to know about the most complex features of the protocol, and the RPC itself becomes hard to implement, to test and to evolve. Those costs would have come with extending the existing handshake through extra parameters and logic so that it fit a stateless-first model. For that reason SEP-2575, "Make MCP Stateless" (created 2025-06-18, status Final), rejected a monolithic handshake and separated the concerns instead.